**Calling List Federation Issuers with curl**

List Federation Issuers, a beta organization endpoint of the Claude API, is called with curl as follows:

```bash
curl https://api.anthropic.com/v1/organizations/federation_issuers \
    -H 'anthropic-version: 2026-10-21' \
    -H "Authorization: Bearer $ANTHROPIC_API_KEY"
```

Although the variable is named `ANTHROPIC_API_KEY`, the bearer credential must be an OAuth access token with the `org:admin` scope. Admin API keys are not accepted. The token comes from `ant auth login --scope org:admin` or from a workload identity federation rule.